Together, `--transform id` and `--raw-output` reduce the output of an `ant` CLI list endpoint to one bare ID per line. The first flag picks the `id` field and the second prints it without quotes. Composing with standard shell tooling is a design goal of this Claude API command-line tool, and line-per-ID output is something `head` and `xargs` can consume directly. This pipeline keeps only the first Claude Managed Agents agent ID:

```bash
ant beta:agents list --transform id --raw-output | head -1
```